**Why add randomness to the wait after a rate-limit error?**

*My eval runner for a Claude app retries 429s immediately until they go through. A reviewer left the comment "jitter + cap". Translation?*

The reviewer wants jittered backoff with a limit on attempts. When a call returns a 429 (rate limited) or an overloaded error, the runner waits before retrying, adds some randomness to that wait (the jitter), and gives up after a fixed number of tries (the cap).

Your current loop has two problems. Retrying with zero delay multiplies cost under rate limits without anything in the scores showing it. It can also escalate one transient 429 into a torn-down batch. Once backoff is in place, record the retry count with each attempt so that the retries are visible.